**One backup model for a mixed Fable and Opus fleet**

*Our services call several Claude Fable and Claude Opus versions. Is there a single fallback ID that's valid everywhere?*

Use `claude-opus-4-8`. It is a permitted fallback model, meaning it is valid in a `fallbacks` list or for a retry that redeems fallback credit, for six requested models: Claude Fable 5.2, Fable 5.1, Fable 5, Opus 5.6, Opus 5.5 and Opus 5. For Claude Opus 5 it is the only permitted choice.

`claude-opus-5` covers nearly as much ground. It is permitted for Claude Fable 5.2, Fable 5.1, Fable 5, Opus 5.6 and Opus 5.5. If none of your services request Opus 5 itself, either ID works across those models. Your account needs access to the model, since an inaccessible model counts as not permitted.